**Why a team appeared in Claude Code without being requested**

If teammates show up in an interactive Claude Code session although you only expected routine delegation to subagents, the cause can be a naming behavior. Claude sometimes names a subagent without being told to, and a subagent named by Claude is launched as a teammate whenever one experimental feature is switched on. That feature is agent teams, controlled by the `CLAUDE_CODE_EXPERIMENTAL_AGENT_TEAMS` environment variable and disabled by default.